Several of Hana's skincare products have been rejected or restricted, and she sells in more than one country. She needs to know which items are affected, whether the trouble lies with individual products or with her whole account, and in which markets it applies.

That is the job of `google-merchant-center-disapprovals`, one of the skills in Google Merchant Center by Markifact, a plugin from the Claude marketplace. The skill finds and fixes Google Merchant Center disapprovals through Markifact. It is meant for disapproved or limited products, for item issues, for account-level problems, and for identifying the countries that each issue affects, which matches Hana's three questions. Any fix would still come to her first, since the plugin's listing says every change waits for the user's approval.